**Where to add an MCP server in Claude for Government**

To make a Model Context Protocol (MCP) server's tools available to members, or to check which servers are set up, a tenant administrator or organization owner in Claude for Government follows this path:

1. Go to **Settings > Config**.
2. Look under **Integrations** and open the **Connectors** card.
3. For a new server, click **Add connector**.

Each entry created this way is a connector, a link between Claude and the external service that runs the server.